Nothing is leaving the merge queue at a logistics startup. Dev, who runs the build tooling, recently turned on GitHub's merge queue, and every entry now waits on an approval check that never shows up on the queue's commits.

The missing check is **Claude Approvals**, which reports who has to approve a pull request under the repository's policy file. Putting that check on merge queue commits depends on the Claude GitHub App's **Merge queues** permission. Without the permission, the queue's commits get no check, so entries wait wherever GitHub requires it.

Dev asks an owner of the GitHub organization to accept the **Merge queues** permission for the Claude GitHub App. With it accepted, Approvals normally marks the queue's commits as passed under the title **Stamped for merge queue**, without evaluating those commits.